**Q: What do I export to lock Claude Code to Opus 4.8? We have teams on Bedrock, Google Cloud and Foundry.**

Set `ANTHROPIC_DEFAULT_OPUS_MODEL` to a version-specific model ID in the form each provider uses. On Amazon Bedrock, the example ID carries a `us.anthropic.` prefix:

```bash
export ANTHROPIC_DEFAULT_OPUS_MODEL='us.anthropic.claude-opus-4-8'
```

For Google Cloud's Agent Platform and Microsoft Foundry, the example is:

```bash
export ANTHROPIC_DEFAULT_OPUS_MODEL='claude-opus-4-8'
```

This pins the `opus` alias to Opus 4.8. The other model aliases follow the same pattern, each with its own variable and a version-specific ID for your provider: `ANTHROPIC_DEFAULT_FABLE_MODEL` for `fable`, `ANTHROPIC_DEFAULT_SONNET_MODEL` for `sonnet`, and `ANTHROPIC_DEFAULT_HAIKU_MODEL` for `haiku`.